**Running work at launch, at exit, or once in CI**

One-time preparation in a CI job or script has its own trigger in Claude Code. Launch with `--init-only`, or pass `--init` or `--maintenance` while in `-p` mode, and the hooks registered under the `Setup` event run. Work that belongs at the opening of sessions, whether new or resumed, goes under `SessionStart` instead. Anything that should happen as the session terminates is registered under `SessionEnd`. Each name is a key in the `hooks` object of a settings file.